`CallError::Api` is the variant of `CallError` to match when handling an error that came from the Claude API. `CallError` itself is the type that the Anthropic Rust SDK (beta) returns for a failed call. The wrapped error has a `kind()` method, and comparing it with `ApiErrorKind::RateLimit` in a match guard picks out rate limits.

```rust
match client.messages().create(params).await {
    Ok(message) => println!("{}", message.text()),
    Err(CallError::Api(error)) if error.kind() == ApiErrorKind::RateLimit => {
        eprintln!("Rate limited: {error}");
    }
    Err(error) => return Err(error.into()),
}
```